A 0% pass rate across all models is more often the sign of a broken eval task than of a genuinely hard one. To rule out breakage, every task should come with a worked solution or gold answer that the grader accepts, and feeding that reference to the grader serves as the spot check. This claim and check appear in `audit.md`, the Phase 1 guide of the eval-audit-and-sweep skill from Anthropic's "Picking the Right Model" workshop.